**`generated_files` in Get chat messages**

`generated_files` is an array (or null) on each message in the Compliance API's Get chat messages response. It lists downloadable files that the assistant created via tool use, such as a PDF, a spreadsheet or a slide deck. The list is distinct from `files`, which holds uploads attached to the message. A generated file is downloaded by its ID from a dedicated endpoint:

```
GET /v1/compliance/apps/chats/generated-files/{claude_gen_file_id}/content
```

Uploads use a different path, `GET /v1/compliance/apps/chats/files/{claude_file_id}/content`.